A Japanese-speaking product manager at a logistics firm asked a colleague whether she would have been able to follow the talks at Code w/ Claude 2026 Tokyo with limited English. For the sessions, the event's language note said yes. They were set to run primarily in English, with some in Japanese, and live simultaneous interpretation was available in both directions throughout the event. An English talk could be followed in Japanese, and a Japanese talk in English.

She could also have looked for talks in her own language, because the agenda marked them. "How to integrate Claude into your daily life" and "The last mile is the spec" both carried the note "presented in Japanese." One part of the day was listed with a single language: office hours were held in English.